**Running a migration or audit end to end in one Claude Code session**

Some engineering jobs, such as a migration, an audit or a bug hunt across a whole codebase, are big enough to run for hours and consume more tokens than an ordinary session. On Claude Enterprise plans, the Claude Code feature that lets Claude complete such a job within one session is called dynamic workflows. Enterprise admins have a deadline for choosing who may use it: June 8, 2026, when the feature arrives switched on by default for everyone in the organization.